**How to state an alts allocation without mixing valuation dates**

This procedure follows the alts-brief skill in Anthropic's Claude for Financial Advisors plugin, which sets a household's alternative investments ("alts") beside its liquid book.

1. **Pull the context.** From Orion Connect, Addepar or Envestnet, get total liquid or investable assets, current cash, the investment policy statement (IPS) or model target percentage for alternatives, and household assets under management.

2. **Handle a missing connection.** If all three reads return `NOT CONNECTED`, say so and offer the advisor the choice to paste, upload or skip. Continue to the brief and mark the liquid and IPS figures "— pending [source]", the marker for a figure nothing has answered for yet.

3. **Keep dates attached in the position table.** A fund that several sources report stays one row. Figures at different as-of dates each appear with their source and date. A figure agreed at the same date is written once with every source that gave it, except when one source rounds a net asset value (NAV) that another states in full, in which case both are shown.

4. **Prefer the platform's percentage.** When the platform reports allocation or exposure percentages, use and cite them. An alts NAV and a liquid balance may be valued as of different dates, which makes the platform-computed figure the defensible one.

5. **Label any hand-built total.** If a NAV must be added to a liquid balance, or one fund's NAV to another's for an alts total, state which values and as-of dates were combined and present the result as approximate. When those dates differ, call it an estimate valued as of different dates and never a value at one date.